**What to send along with tool results**

An agent loop on Claude Fable 5.2 receives a `tool_use` block, runs the tool and sends the result in the next Messages API request. That follow-up request needs one more thing from the earlier response, returned exactly as it arrived: the model's `thinking` blocks. The requirement isn't limited to tool calls. On each turn of a Claude Fable 5.2 conversation, the blocks are resent without modification, and those that are empty are included too.